Diego, a developer at a surveying firm, has the ID of a file on Anthropic's API and wants what is inside it. The Python call he tried gave him a record about the file instead of its contents.

He called the metadata method. The Anthropic Python SDK splits these two jobs across separate beta methods on `client.beta.files`:

```python
content = client.beta.files.download(file_id)
metadata = client.beta.files.retrieve_metadata(file_id)
```

`download(file_id)` is for a file's content. It sends GET /v1/files/{file_id}/content and returns a `BinaryAPIResponse`. `retrieve_metadata(file_id)` is for a file's metadata. It sends GET /v1/files/{file_id} and returns a `BetaFileMetadata`. Both take only the file's ID and both use GET, so the /content suffix is what distinguishes the requests. The content call, `download`, is the one that matches Diego's goal.